**Q: If the agent is watching live in the Zoom plugin's loan form walkthrough, don't they see the SSN as the customer types it?**

They don't. In the workflow example of the Form Completion Assistant use case, part of the partner-built Zoom plugin in Anthropic's knowledge-work-plugins repository, the joined agent sees the form except for masked fields such as SSN and date of birth. When the customer enters an SSN, the agent's view shows only `***-**-****`.

The agent still guides the process by highlighting fields with the pen tool while talking. In the example the agent highlights "SSN" and says "Enter your SSN", then highlights the date of birth with "Now your date of birth". The Zoom Cobrowse session ends after the form is submitted.